**Worked example: four requests to Claude with Configure Memory**

Configure Memory is a plugin in the Claude marketplace that gives Claude access to a user's Configure profile, a store of saved memories and preferences. It provides five tools:

- `configure_profile_read`
- `configure_profile_search`
- `configure_profile_remember`
- `configure_profile_remember_many`
- `configure_profile_forget`

The requests below are illustrations. Each is paired with the action that the plugin's listing describes and with the tool whose name matches that action.

1. **"What's in my Configure profile?"** The listing says Claude shows the profile when asked. The matching name is `configure_profile_read`.

2. **"Remember that I like meeting notes as bullet points."** Told to remember something, Claude saves it to the profile, which corresponds to `configure_profile_remember`. Had the user named a few things at once, such as bullet points, short summaries and action items placed first, Claude would save those as well, and `configure_profile_remember_many` is the name that fits.

3. **"Write up these notes the way I like them."** This help depends on something the user saved, and in that situation the listing says Claude can search the profile for it. The matching name is `configure_profile_search`.

4. **"I've changed my mind, so drop the bullet point preference."** According to the listing, Claude can delete a memory that it saved. The bullet point preference qualifies, because Claude saved it in step 2. The matching name is `configure_profile_forget`.